**The Claude Cookbook data analyst flow on Claude Managed Agents**

The data analyst agent in the Claude Cookbook has four parts from start to finish: a reusable environment and agent, a session that mounts the CSV, a live event stream, and a downloaded HTML report. The environment is the container template, the agent is the model with its prompt and tools, and the session is the running instance. To analyze other data, swap in your own CSV at the upload step of the Python notebook and re-run from there.

```python
DATA_PATH = Path("example_data/data_analyst_agent/sales_data.csv")  # replace with your CSV
with DATA_PATH.open("rb") as f:
    dataset = client.beta.files.upload(file=(DATA_PATH.name, f, "text/csv"))
```